Six permissions attach to work contributed to Anthropic's k12-teacher-skills project: reproducing it, preparing derivative works, displaying it publicly, performing it publicly, sublicensing it, and distributing it, along with those derivative works. Anthropic holds these permissions, as do recipients of software it distributes, on terms described as perpetual, worldwide, non-exclusive, no-charge, royalty-free and irrevocable. Contributors give them through the copyright license grant in section 2 of the project's Individual Contributor License Agreement, version 2.2.